The Contact Center iOS preflight runbook in the partner-built Zoom plugin for Claude covers cleanup in step 5, "Confirm Cleanup + Upgrade Posture". It gives two pieces of cleanup advice for Zoom Contact Center integrations. The first is to end the channel session and release service resources cleanly. The second applies to iOS integrations specifically, which should forward app lifecycle callbacks.